# Postmortem: 403 Forbidden in a transcript export job

**Summary.** A new job that lists sessions through the Compliance API failed on its first run. Calls to `/v1/compliance/apps/sessions/local` and `/v1/compliance/apps/sessions/remote` both returned 403 Forbidden.

**Background.** The session endpoints let compliance reviewers list the sessions that users run in Claude apps and agents, such as Cowork and Claude Code, and retrieve their transcripts. They support eDiscovery (electronic discovery) exports and data loss prevention (DLP) enforcement. Only Claude Enterprise organizations can use them, and ours is one, so eligibility was ruled out first.

**Cause.** The job had been configured with a key beginning `sk-ant-admin01-`, which marks an Admin API key. The engineer reasoned that an administrative key would be enough for read-only endpoints. Both families are indeed read-only, but neither accepts Admin API keys, and a call authenticated with one returns 403.

**Fix.** We switched to our existing Compliance Access Key, which carries the `read:compliance_user_data` scope that the session endpoints require. The Compliance API's chat, file, and project endpoints already used that same key and scope. No new key, scope, setting, or client update was needed.

**Second defect found during review.** The job tried to fetch user IDs before every listing and planned to filter both lists by user. We corrected three points:

1. An organization-wide session listing has no prerequisite, so it needs no user lookup.
2. Narrowing the remote list (sessions in the cloud) to specific users takes user IDs from the List organization users endpoint.
3. The local list (sessions on users' machines) offers no user filter, so that step was removed.